**Finding FX rates and DR.GET Excel functions through Claude**

Someone who needs a foreign exchange (FX) rate or wants to look up a DR.GET Excel function can do so from Claude with the right connector added. Browsing the company profile, the filebox and the org structure is possible the same way. The plugin that provides these lookups is Datarails FinanceOS, which links Claude to a company's consolidated financial data in Datarails.